Founders starting an interview about Claude Managed Agents often need concrete examples of what an agent can be. Seven patterns fill that role: a specialist team, a recurring compliance or digest scan, an assistant that remembers users, an issue → PR engineering agent, a document-producing analyst, an ops responder with approval, and a data analyst. Each is paired with an official cookbook or doc, a version to build today (the v0), and follow-on upgrades. Anthropic's launch-your-agent skill for Claude Code keeps this list of archetypes in its examples bank, `examples-bank.md`.